A film-production assistant breaks down a screenplay scene by scene with tools. Some scenes are short and some are huge, and the developer can't decide whether to summarize the history by size or at scene boundaries.

The tool runners in Claude's TypeScript and Ruby SDKs for API version `2026-10-21` support either choice. Compaction, the summarizing of a conversation, can start in two ways:

- **At a token threshold.** Pass `betas: ["compact-2026-01-12"]` and add a `compact_20260112` edit to `context_management`, with an `input_tokens` trigger. The threshold must be at least 50,000 tokens.
- **At a moment you pick.** Call `runner.compactBeforeNextTurn()` in TypeScript, or `compact_before_next_turn` on the runner in Ruby.

Size-based summarizing fits the first, and scene boundaries fit the second. The former client-side options, `compactionControl` and `compaction_control:`, are removed from these SDK versions.